**Q: I keep pasting terminal output into Claude Code in VS Code, because I figured Claude can't see my terminal. Is that still true?**

Not any more. Claude Code 2.1.345 (December 10, 2026) added tools in VS Code that let Claude see your recent terminal commands together with their output, and list your open tabs. After a command fails in the terminal, Claude can look at the command and what it printed, without a paste from you. You control this access through permission rules: a rule can make each of these tools ask first, or turn it off. These tools were listed as a VS Code addition.